`plugins/healthcare/` is the folder that holds the Claude for Healthcare plugin in the anthropics/healthcare repository. It has three subfolders and an `.mcp.json` file. `skills/` contains procedures that Claude reads, `agents/` contains specialists for narrow judgments, and `workflows/` contains pipeline jobs. Those pipeline jobs are run via the `/workflows` command.